A tutoring marketplace is cutting ties with a scheduling vendor. The developer's offboarding script deletes the vendor's credential from Claude's configuration without trouble, then fails with a `400` on deleting the vendor's domain from the same place.

The configuration is a Claude Tag Bundle, whose contents are instructions, repositories, plugins, credentials, and domain entries. This one has an unsupported attachment, such as one to a project or to an Enterprise Grid as a whole. On such a Bundle, the Claude Tag API (beta, Claude Enterprise organizations only) permits a single content change, which is deleting credentials. Anything else, including deleting a domain entry, returns `400` with `bundle_attachment_not_supported`. The script can keep its credential step. For the domain entry, it should hand off to someone who can change the Bundle in claude.ai, such as an organization owner or a Claude Tag admin.